**`<routine-fire-payload>` and leaked tokens**

The `<routine-fire-payload>` wrapper determines how text from a leaked token reaches a Claude Code cloud scheduled task (formerly a routine, in research preview). A task with an API trigger has a bearer token, and anyone holding that token can send a `text` value to the task's `/fire` endpoint. The wrapper makes such text arrive labeled as untrusted data rather than as direct instructions to the task. It changes how the text is presented, while the token holder can still send it.